Comparing two configurations for a bakery chain's inventory-note service, a developer spots a mismatch. The one she made by clicking through the Claude Console shows 600 seconds, and the one her script created shows 3,600, although she typed neither number.

Both values are defaults for a federation rule, the Workload Identity Federation resource that sets the scope and lifetime of tokens minted for a matching JWT. The default depends on how the rule is created. The **Connect workload** wizard prefills `token_lifetime_seconds=600` along with `oauth_scope=workspace:developer`. An API request that omits `token_lifetime_seconds` gets 3,600 seconds.

The wizard's scope and lifetime can both be adjusted when a workload needs something different, and the lifetime accepts 60 to 86,400 seconds. To get matching rules, she can set `token_lifetime_seconds` explicitly in the script or change the prefilled value in the wizard.